**How should I describe an MCP tunnel's protection in a design review?**

*My draft says "the tunnel secures the MCP server end to end." It's for Claude Enterprise. A reviewer flagged the line as too strong. Is it?*

The reviewer is right. An MCP tunnel doesn't protect everything, and its security model is organized in two parts: what a tunnel protects and what remains. Give your review the same two headings and fill both from the **Security model** reference for Claude Enterprise MCP tunnels.

OAuth sign-in shows why one blanket sentence misleads. A tunnel hostname accepts connections only from Claude, which you can state. The authorization endpoint, however, is called by the member's browser and must be public or on a corporate network that the device is on, so that call doesn't use a tunnel hostname.